**Q: Linked my Ultra plan to a Console org. Where do I see the credits and when they expire?**

Look in the Claude Console, on the Billing page at `platform.claude.com/spending/billing`. The Claude API credits included with Max, Ultra, and Team plans are listed there in the **Promotional credits** section, which gives both the amount and the expiry date.

You made the link on claude.ai, but the credits are delivered to the Console organization you selected. The date is worth checking because unused credits expire when the billing cycle ends (monthly on annual plans) and don't carry into the next period.